**I ran `/employment-legal:matter-workspace` and got an explanation that workspaces are off, with no error message. Is something broken?**

Nothing is broken. The matter-workspace skill, part of the employment-legal plugin in Anthropic's claude-for-legal repository, keeps client matters separate, and it does not run when `Enabled` is `✗` under `## Matter workspaces` in the practice-level CLAUDE.md (the plugin's practice profile). The skill tells Claude not to raise an error there, because disabled is the expected state for in-house users. Claude is instead to explain that workspaces are off. For users who really work across multiple clients, it is to suggest re-running the setup interview and selecting a private-practice setting:

```
/employment-legal:cold-start-interview --redo
```

If you are in-house with one client, the plugin works from practice-level context automatically and you don't need the skill.